Gene set enrichment analysis is available to Claude users through a marketplace plugin that relies on the Enrichr API and has multi-library support, meaning that it works with more than one of Enrichr's gene set libraries. Tianqi Tang made this plugin, which takes the form of a Model Context Protocol (MCP) server. The Claude marketplace lists it under the name Enrichr MCP Server.